The maker of an email subject-line suggester never asked Claude to reason before replying, and her Messages API requests carry no `thinking` field at all. After upgrading from Claude Haiku 4.5 to Claude Haiku 5.5, she finds thinking blocks in some responses and wonders who switched them on.

Nobody did. On Claude Haiku 5.5, adaptive thinking, the mode in which the effort setting governs how much the model reasons before answering, is active by default. Omitting `thinking` leaves it on, just as sending `{"type": "adaptive"}` does. Turning it off takes an explicit value:

```json
{
  "model": "claude-haiku-5-5",
  "max_tokens": 16000,
  "thinking": { "type": "disabled" },
  "messages": [{ "role": "user", "content": "..." }]
}
```

She can also leave thinking on and choose a lower `output_config.effort` level. Claude Haiku 5.5 then thinks less and can skip thinking on simpler requests.